**Q: Prior auth skill, first step: how long, and where does the result go?**

The first step of the Prior Authorization Review Skill, from Anthropic's anthropics/healthcare repository, is Subskill 1, called Intake & Assessment. The skill lists its duration as 3-4 minutes. Its consolidated output is written to one file, `waypoints/assessment.json`, in the directory that the skill uses for each subskill's results:

```
waypoints/
├── assessment.json          # Subskill 1 output (consolidated)
└── decision.json           # Subskill 2 output (final decision)
```

Subskill 2, Decision & Notification, depends on that file. If Subskill 2 is invoked without `waypoints/assessment.json`, Claude is instructed to tell the user to complete Subskill 1 first.